When adapting a Messages API call into a cURL request for Claude Models on Google Cloud (Google managed), a developer removes `model` from the body, since the model is identified by the endpoint URL. That is one of the two main differences, and version passing is the other. In the remaining respects the two request formats are nearly identical.